Response structs in the Anthropic Go SDK, such as the `message` value returned by `client.Messages.New()`, expose the raw JSON that the Claude API sent. Reading that JSON as a string is how an application accesses undocumented response properties. The call depends on the scope: a property the struct lacks, a property it defines, or the entire response.

```go
message.JSON.ExtraFields["my_field"].Raw() // property not defined on the struct
message.JSON.ID.Raw()                      // property defined on the struct
message.RawJSON()                          // whole response
```